**My MCP client only speaks protocol version 2026-07-28. Can it connect to the Java weather server from the "Build an MCP server" tutorial?**

No. The Java version of that Model Context Protocol (MCP) weather tutorial runs on MCP protocol version 2025-11-25, which is the version supported by the latest stable release of the MCP Java SDK. A client needs to support 2025-11-25 as well in order to connect. A client limited to 2026-07-28 cannot talk to this Java server, while a client that also handles 2025-11-25 can. Before testing the Java weather server, check which protocol versions your client supports.